**I counted 18 tools on the CNA TAIWAN NEWS connector. Did I get that right, and which ones don't fit the obvious groups?**

Your count is right: the 中央社新聞 CNA TAIWAN NEWS connector in the Claude marketplace lists 18 tools. Fifteen fall into clear groups, namely four news tools, four photo and video search tools, three fact-check tools and four render tools. The remaining three are `cna-translation-lookup`, `cna-word-map` and `o-info-search`. The listing gives these names without explaining each tool's function. All of them belong to a connector that lets Claude query the proprietary database of Taiwan's CNA (中央社) and requires an active account.